Every machine at a solar-panel installer already exports `GOOGLE_CLOUD_PROJECT` for other tooling. A developer adding a quote-drafting script assumes that this variable is enough to send the `ant` CLI's Claude calls through Google Cloud.

It is not. `ant` switches to Claude Models on Google Cloud (Anthropic managed), the Anthropic-operated Claude API reached through a Google Cloud project, when the platform's own project, workspace ID or location is set. That can be done by variable (`ANTHROPIC_GOOGLE_CLOUD_PROJECT`, `ANTHROPIC_GOOGLE_CLOUD_WORKSPACE_ID`, `ANTHROPIC_GOOGLE_CLOUD_LOCATION`) or by flag, such as `--google-cloud-project`. The generic `GOOGLE_CLOUD_PROJECT` by itself triggers nothing.

On `ant` 1.43.0 or later, signed in with `gcloud auth application-default login`, the developer runs:

```bash
export ANTHROPIC_GOOGLE_CLOUD_WORKSPACE_ID="wrkspc_..."
ant auth status
```

The switch has worked when `Google Cloud` appears as the active credential.